Mei's Claude Code session ended when she quit her terminal on Friday. On Monday her pull request has three new comments from the team's lint bot, and nobody has answered them. The watch, meaning Claude's ongoing work on failing checks, conflicts and comments, ended along with the session.

The command for restarting a watch is `/steward`, which skips the review that `/ship` performs. She checks out the branch of her open pull request and types `/steward` at the Claude Code prompt, including any base branch or bot that she named before. Since she had added the lint bot the first time, she names it again:

```text
/steward +my-lint-bot
```

Claude then goes back to watching the pull request from the new session.